# Specification: a preflight validator for an internal Claude API gateway

Our gateway forwards requests from many teams to the Claude API. The validator inspects each request first and warns about likely problems. Four rules are in scope, and the implementer takes the exact values from the linked pages.

**Rule 1: turn-scoped system messages need their header.** These messages have their own beta header, so warn when it is absent. They are described alongside mid-conversation system messages at `https://platform.claude.com/docs/en/build-with-claude/mid-conversation-system-messages.md`. Link that page in the warning, since it also explains the effect on the prompt cache.

**Rule 2: fast mode has entry conditions.** Compare the request with the supported models, the models that require a beta header, platform availability and the features fast mode can't be combined with. Access and rate limits are confirmed when a team onboards. All of this is at `https://platform.claude.com/docs/en/build-with-claude/fast-mode.md`.

**Rule 3: thinking settings must suit the model.** For a request meant to run without thinking, check through the Models API whether the model can do so. For a thinking display option, verify any beta header it needs. `https://platform.claude.com/docs/en/build-with-claude/thinking.md` covers both, plus streaming behavior and which models write progress updates.

**Rule 4: flag rewritten history.** Preserved thinking's prefix checks concern edits to earlier turns. The result of a failed check is described per model, so the warning must name the model. Take the checked edits, affected models and handling of both outcomes from `https://platform.claude.com/docs/en/build-with-claude/preserved-thinking/prefix-checks.md`.